"How much of our code can a stranger reach before logging in?" a CTO asks Jonas, whose cache server ships with authentication switched off by default.

The report of the early reachability audit, in the attack-surface-analysis skill of the Claude Security plugin for Claude Code, answers with numbers:

- entry points inventoried
- lines of code (LoC) reachable before each boundary, absolute and as % of core LoC, recording what counted as "core"
- items per boundary and per intent class
- state-ordering findings by shape
- unintended-early and boundary-bookkeeping findings by boundary
- unproven items, whose traces could not be completed, listed separately

In Jonas's server, configuration decides whether the authentication boundary exists, which makes it configuration-created. The report then gives both configurations: the default and the one enabling the strongest authentication the program supports.